Lucía supports data analysts who depend on a plugin's MCP servers in Claude Code v2.1.326. When her team's vetting code threw an error, its fallback refused the entire plugin and the analysts lost those servers too.

On v2.1.326 or later, returning `{ refuse }` from a policy mod keeps out the whole plugin, including MCP servers and hooks in `hooks/hooks.json`. A policy mod's `plugin.register` hook decides whether another mod (a plugin running code inside Claude Code) loads. Its JavaScript `.catch` handler, which runs when the check throws, can be narrower:

```javascript
on('plugin.register', checkMod).catch(async ($, e, next) => {
  if (e.tier !== 'user') return next(e)
  if (e.provides && !next.called) return next({ ...e, provides: { ...e.provides, modules: [] } })
  return { refuse: 'Acme policy check failed, so this mod was not loaded' }
})
```

`e.provides` (v2.1.326 or later) lists the plugin's parts. When it is present and `next.called` is false, emptying `provides.modules` stops only the unchecked mod. Don't rely on this handler for a check that exceeds its time limit.